A prompt that measured 10,000 tokens on Claude Haiku 4.5 comes to roughly 13,000 on Claude Haiku 5.5, though the real figure varies with content. Old token counts and cost estimates therefore can't be reused, and `max_tokens` should be revisited after prompts are recounted. The increase of approximately 30 percent comes from the tokenizer, which Claude Haiku 5.5 shares with Claude 4.7 and later models.